No ad account is needed, according to its listing, for one Claude marketplace plugin that creates paid ads and writes their copy from a website URL, offer, or brand kit. Poptin lead capture is available with it as an option rather than a requirement. The plugin described this way is Ads Creation & Copy - Automations.app.